**I'm new to this. If I use the Poptin email plugin with Claude, what can it do to my campaigns, and does it check with me before sending?**

Campaign work in the Email Campaigns & Newsletters - Poptin plugin is handled by a skill called `manage-poptin-email-campaigns`. According to the plugin's Claude marketplace listing, this skill creates, edits and designs Poptin email campaigns and reviews whether they are ready to launch. Its description attaches conditions to sending: the tests it sends are approved tests, and it sends or schedules campaigns with confirmation. For campaigns that already exist, the skill can pause them, resume them or delete them.